**Q: Cowork OTel export: which setting gets me what Claude replied, and which gets tool arguments?**

Two separate **Content capture** checkboxes cover those, under **Monitoring** in **Organization settings > Data and privacy**. Cowork monitoring is offered on Team and Enterprise plans.

- **Claude's responses** adds model response text to the events sent to your OpenTelemetry collector.
- **Tool inputs** adds the `toolDetails` content, such as the arguments a tool was called with.

If you configure devices through `otlpContentCapture`, the managed configuration key deployed to each user's device, the equivalent categories are `assistantResponses` for **Claude's responses** and `toolDetails` for **Tool inputs**.